**Q: Claude's answers on our hardest analysis prompts feel thin. Is there a dial for depth, or is switching models the only option?**

There is a dial, and it's called effort. Effort controls how many tokens Claude spends on a response, so a single model can be moved toward more depth or toward more speed and lower cost.

It also tunes thinking, the reasoning that Claude does before it answers, by changing how readily and how deeply Claude thinks. Raise effort for shallow answers like yours. Lower it when routine requests cost too much or take too long. All thinking is billed as output tokens whether or not you see it, and in the Messages API long thinking can use all of `max_tokens` before the answer starts. In Managed Agents, you set effort on the agent's model.